**Worked example: sorting five CA files for an MCP tunnel in Claude Enterprise**

An administrator who is bringing their own certificates to an MCP tunnel in Claude Enterprise finds five certificate authority (CA) files. The tunnel will use the certificate option called "Your own CA". Each file gets a verdict.

**File 1 holds two PEM-encoded certificates joined together.** It is out. The CA file has to hold a single PEM-encoded certificate, and its size can't exceed 8 kB.

**File 2 is an intermediate CA, signed by the company's root.** This one is deceptive, because the upload would finish with no error. The type is still wrong: the tunnel needs a private, self-signed root. If this intermediate were the only CA on the tunnel, every request would fail.

**File 3 is a publicly trusted root.** Anthropic refuses it. Being a root is not enough when the root isn't private.

**File 4 is a private, self-signed root made for this tunnel, with 60 days left.** The type and the use are right, and the certificate is inside its validity period, which every CA must be. However, "Your own CA" adds a stricter rule: more than 90 days of validity must remain. Sixty days falls short, and exactly 90 would too.

**File 5 is a private, self-signed root with a year left, which also issues certificates for other internal services.** Its type and remaining lifetime pass, but the CA has to be dedicated to the tunnel, and this one is shared.

None of the five qualifies. The administrator creates a new private, self-signed root, uses it for the tunnel only, gives it more than 90 days of validity, and exports it alone as one PEM-encoded certificate of 8 kB or less.